Suppose one job polls the Activity Feed while another calls a different `/v1/compliance/*` endpoint with its own key from a linked organization. Their requests count against the same pool, because Anthropic's Compliance API allows 600 requests per minute for each parent organization across all keys, linked organizations and endpoints. If either job uses the remote session endpoints, a second request budget applies on top, unlike with the local session endpoints.